**Troubleshooting: no comment box, or a refused save, on the Security posture page**

These symptoms concern attestations in claude.ai, the records of how an organization stands on a security control. Each attestation has fields, such as its value and dates, and can have a comment, the written answer to a question the page asks.

**Symptom: the page asks no question and offers no comment box.** This is how the Security posture page behaves when the organization cannot save comments. Some data-handling settings cause it, and those of a HIPAA-ready Enterprise plan are an example. On that plan the fields are stored, but comments usually cannot be saved. Any comment that is saved remains stored. Using customer-managed encryption keys (CMEK) or zero data retention (ZDR) for Claude Code does not lift the restriction, since such a setting applies alongside them.

**Symptom: an older comment has disappeared from view.** A comment saved before the comment-blocking settings applied is still stored. The page hides it.

**Symptom: attesting to a control again is refused.** The control may have a hidden comment. The page usually declines the save in that case in order to protect the comment.

**What to avoid.** Clearing the attestation is a destructive response to a refused save, because it deletes the hidden comment. The refusal is also not guaranteed: if a new attestation does save, it can delete the hidden comment too. Any attestation made before the settings applied might carry one.

**What to do.** If the organization might need that comment, contact the Anthropic account team before clearing the attestation or attesting again.